**Side by side: one citation in a complete response and in a stream (Claude API)**

The citations feature of the Messages API works with or without streaming. What changes is how the citation reaches the client.

**Complete response.** The citation already sits in the `citations` list of its `text` block. This block cites a custom content document, whose text blocks are supplied by the developer:

```json
{
  "type": "text",
  "text": "important findings",
  "citations": [
    {
      "type": "content_block_location",
      "cited_text": "These are important findings.",
      "document_index": 2,
      "document_title": "Custom Content Document",
      "start_block_index": 0,
      "end_block_index": 1
    }
  ]
}
```

The range 0 to 1 selects just the first block of the third document in the request. Claude's wording, "important findings", differs from the exact passage in `cited_text`, which is not counted toward output tokens.

**Stream.** Text and citation arrive separately. An example stream for the block at `index` 0 runs in this order:

1. `message_start`
2. `content_block_start`, `index` 0
3. `content_block_delta`, `index` 0, with a `text_delta` such as "According to..."
4. `content_block_delta`, `index` 0, with a `citations_delta`
5. `content_block_stop`, `index` 0
6. `message_stop`

Steps 3 and 4 use the same event name, so a client has to inspect `delta.type`. In step 4 the payload has this outline, with further fields omitted:

```json
{"type": "citations_delta",
 "citation": {"type": "char_location", "cited_text": "...", "document_index": 0}}
```

That delta holds one citation, here a `char_location` pointing to a plain text document. The client appends it to the `citations` list of the current `text` block, which rebuilds the structure shown in the complete response.